As a Claude Platform feature, token counting serves three purposes. It lets a developer manage rate limits and costs proactively, it supports smart decisions about which model a request is routed to, and it helps optimize a prompt to a specific length. The feature works by determining the number of tokens in a message before that message reaches Claude, which is the information each of the three purposes relies on. Its figure is an estimate of input tokens.